An administrator, Greta, maintains one usage display for a mixed team and notices that the five-hour figure sometimes vanishes. In the Claude Code status line JSON, `rate_limits` has up to three windows:

- `five_hour` and `seven_day`, each with `used_percentage` and `resets_at`.
- `spend_limit`, with `used_percentage`, `resets_at`, `used_usd`, `limit_usd` and `period`, for example `"monthly"`.

Each window may be independently absent, and Claude Code drops one once its `resets_at` time (Unix epoch seconds) passes. That can explain the vanishing figure, so Greta checks each window separately.

`rate_limits` appears only for claude.ai Pro, Max and Ultra subscribers, or behind a Claude apps gateway that sets a spend limit, after the session's first API response. `spend_limit` applies behind the gateway and requires Claude Code v2.1.251 or later. Its `used_usd`, `limit_usd` and `period` fields can be absent and need v2.1.284 or later on both Claude Code and the gateway.